The subpoena-triage skill, part of the litigation-legal plugin in Anthropic's claude-for-legal GitHub repository, tells Claude how to finish its work on a subpoena served on the company. Claude is to end with the next-steps decision tree, a list of possible follow-up actions defined in the `## Outputs` section of the plugin's CLAUDE.md. The options are meant to be customized to what the triage just produced. The skill puts the division of labor this way: "The tree is the output; the lawyer picks."